# Tutorial: surveying an agent's sessions before a cleanup

A support bot built on Claude Managed Agents (beta) has piled up sessions. This tutorial uses the Python SDK's `client.beta.sessions` namespace to see what exists before anything is retired.

**Step 1: walk the list.** For forward-only traversal, loop over the page object itself, with no cursor handling.

```python
page = client.beta.sessions.list(limit=50, agent_id=agent.id)
for listed_session in page:
    print(f"{listed_session.id}: {listed_session.status}")
```

`agent_id` restricts results to one agent, and `limit` sets how many sessions each page holds. The page also exposes `.data`, `.next_page` and `.prev_page` for manual paging, with `None` in a cursor at either end.

**Step 2: pick the direction.** Output begins with the most recent session, because `order` defaults to `desc`. Cleanup usually starts from the other end, which the underlying request gets with `asc`:

```
GET /v1/sessions?order=asc&limit=50
```

Keep that `order` on every request that reuses a `page` cursor, since a mismatch returns a 400 error. The same error follows if a `created_at` filter is changed to exclude the cursor's position. Other filters and `limit` may vary.

**Step 3: recheck one candidate.**

```python
retrieved = client.beta.sessions.retrieve(listed_session.id)
if retrieved.status == "idle":
    client.beta.sessions.archive(listed_session.id)
```

The check matters because a `running` session can be neither archived nor deleted. It is not complete: with a workflow run open, archiving an `idle` session might return a 400 error or end the run. The alternative, `client.beta.sessions.delete(...)`, is permanent.